**Questions from console users about risk detection on self-hosted Claude Managed Agents**

Risk detection reviews agent sessions on a self-hosted server, emails about new high-risk ones, and can pause an agent that meets the automatic pause rule.

*My agent is paused. Why can't I resume it?*
When risk detection or an administrator paused the agent, the right to resume it belongs to administrators alone. Anyone else has to ask one.

*Will the agent stay running once an administrator resumes it?*
It might not. If the agent still meets the automatic pause rule, the next check can pause it again.

*What does it mean when the agent's page shows no **Resume** at all?*
Risk detection might be off on that server. It is off when the server uses its own authorization service, and on a server that's set up for several tenants or to reject calls with no workspace. A `risk_detection.serve` value of `false` is another cause to check.

*Why don't the emails link to the console?*
The `console.url` setting needs to be set. Its value has to be an `https` address made up of the scheme, host, and port, with nothing more. A value with another scheme produces `console.url is not an https URL`, and a value with a path after the host produces `console.url carries a path`.

*Where does an operator see those errors?*
They show in the server log. On Docker Compose, this command prints it:

```bash
docker compose logs migrate cma-server
```

The `check-mail` command shows the mail errors as well. A corrected setting is followed by a server restart.